# "Can we try it on one team?" A conversation about CMEK on Claude Enterprise

*Two colleagues discuss customer-managed encryption keys (CMEK), which let Claude protect data with a key that the customer holds. Theirs is in Google Cloud KMS.*

**Tomás:** I'd like to switch the key on for my team alone and see how it goes.

**Ingrid:** Claude Enterprise has no such option. The key applies to the whole organization, and you can add only one. You may be thinking of Claude Platform, where adding a key and attaching it to a workspace are two separate steps.

**Tomás:** Then I'll add it and take it out on Friday.

**Ingrid:** You can't remove it or replace it once it's added. It also turns off or changes some features for every user. A trial belongs in a separate organization.

**Tomás:** What if we delete the key in Google Cloud instead?

**Ingrid:** Then Anthropic can't recover the data that the key protects.

**Tomás:** A separate organization it is. Where does an Owner start?

**Ingrid:** In claude.ai, open **Organization settings**, then the Data and privacy page at claude.ai/admin-settings/data-privacy-controls. Find **Encryption keys** and click **Add key**. Enter a **Display name**, select **Google Cloud KMS**, tick the box confirming you've read the CMEK documentation, and click **Continue**. The key's full resource name goes in next, followed by **Add**.

**Tomás:** How do I know it worked?

**Ingrid:** Allow up to 30 seconds for the check. **Encryption key configured.** is the good outcome, and you click **Done**. If you see **The encryption key couldn't be added.**, find the cause and retry. After a success, the key protects data written from then on.